Search events from Claude's web search tool travel in the same stream as the rest of a Messages API response when streaming is enabled. The stream includes a pause while the search runs, and its position is predictable. First the search query is streamed, then the stream goes quiet, and then the search results arrive, followed by Claude's response with citations. A client can use the end of the query as its cue that a wait is about to begin.